Claude Platform on AWS routes organization-management (Admin API) requests through Amazon's gateway. Each request is signed with the user's AWS credentials. The two credential types that Claude Console organizations use for administration, an Admin API key (`sk-ant-admin...`) and an OAuth token such as one with `org:admin`, do not work on this platform.